**A combined Claude response can be incomplete and billed several times**

One response from the Anthropic SDK doesn't always mean one billed request or a finished turn. If the SDK continued a paused Claude turn on the application's behalf, every underlying request is charged. Should the API return no resumption token, or the turn use up its allowed number of resuming requests, the output may end early, so the final response needs inspecting. Both points apply to SDK automatic resuming in the Resumable Messages beta.